A recipe assistant sends the same long system prompt to the Claude API with every question. Its developer turned on prompt caching, fired her test requests all at once, and saw the cost per request go up. She suspects caching doesn't suit her app.

The more likely culprit is the test. Prompt caching saves money when later requests read a prefix that an earlier request wrote, and the writes are billed at 1.25x. In a test against a cold cache those writes dominate, and a real saving reads as a regression.

Validating a caching change needs a warm cache. She runs the sample sequentially, one request after another, and measures from the second request on, leaving the first out of the comparison. Those later requests show whether caching lowered the cost per task against her previous configuration.